**Since only Owners can set the environment on a Claude Tag channel rule, ordinary Slack members can't get sessions onto our runners, right?**

They can. A channel rule matches by name, so anyone able to create or rename a Slack channel can make its name fit the pattern. Claude's new sessions in that channel can then start on your self-hosted runners. The Owner requirement controls who picks the environment, not who names channels.

Choose an environment that any channel the rule covers could safely use. With a rule for all workspaces, that means channels in every connected workspace. Also give each session its own fresh container or VM, so that one channel's sessions can't read another channel's transcripts and memory.